Anthropic Human Review is controlled, on Claude Platform with Anthropic-managed storage, by the **Who reviews flagged cases?** setting, provided the Claude Console shows it. **Anthropic** turns the review on, which lets a small, specialized Anthropic team review what automated safety monitoring finds. **My organization** turns it off. A change in either direction can take up to 2 hours to apply. The shorter name Human Review means the same thing.